`error.details.error_code` is the field in the response body where the Claude Tag Get Bundle endpoint reports its specific error code, for example `api_key_scope_missing`. Get Bundle is the beta Claude API endpoint that retrieves one Bundle, a named set of access for Claude in Slack. Besides these specific codes, the endpoint can also return the general HTTP errors of the Claude API.